**Letting Claude run a plugin's script by name**

A plugin author may want Claude to run a bundled program in Claude Code by typing only its name, such as `hello-plugin`. That works when the program is on the shell's `PATH`. Claude Code arranges this for the Bash tool's shell and for PowerShell tool commands that run outside the sandbox, for as long as the plugin is enabled. PowerShell commands inside the sandbox are the exception and won't see the program. The place to put such files is the `bin/` folder at the plugin root.